**Q: We create an agent memory store per end user with Anthropic's Terraform provider. Is there somewhere to record who each store belongs to, and how much can I put there?**

Use the optional `metadata` argument of `anthropic_beta_memory_store`. It is a Map of String holding key-value pairs for your own use, and the end user that the store belongs to is a typical thing to keep there. The agent doesn't see these pairs, unlike the store's `description`, which goes into the agent's system prompt when the store is attached.

Three limits apply to `metadata`. A store has at most 16 pairs, each key is 1 to 64 characters long, and each value is at most 512 characters.